The lifecycle of an MCP app widget, an interactive UI rendered inline in chat with `@modelcontextprotocol/ext-apps`, is laid out in the `build-mcp-app` skill of Anthropic's `mcp-server-dev` plugin. Claude calls a tool that declares `_meta.ui.resourceUri`. The host fetches that HTML resource and mounts a fresh iframe for the call. The widget script runs, sets its handlers and calls `await app.connect()`. The host then pipes in the tool's return value, which fires `ontoolresult`. After the widget renders and the user interacts, it calls `sendMessage`, `updateModelContext` or `callServerTool` as needed.

```js
app.ontoolresult = ({ content }) => {
  const data = JSON.parse(content[0].text);
  renderUI(data);
};
await app.connect();
```